Say a Claude Sonnet 5.6 request with strict tool use or structured outputs should produce around 2,000 tokens, thinking included. Allow roughly 4,000. A response under these features can consume more output tokens than it hands back, so the guideline is about double the expected output. Put that figure in `max_tokens`, which the Java and PHP SDKs call `maxTokens` and the C# and Go SDKs call `MaxTokens`.